**Dropped thinking blocks after a model switch**

Thinking blocks from Claude Sonnet 5.6 are dropped by the API when a request goes to a different model, unless that model is Claude Opus 5.6. Claude Sonnet 5.5's blocks, in comparison, carry over to several other models. The dropping can affect an application with no API error. The client should keep sending the full history, blocks included, so that Claude Sonnet 5.6 can read its own earlier reasoning if the conversation later switches back to it.